**Q: To put playlists on a Zoom Video Management channel, I PATCH the channel itself with the playlist list, correct?**

The Zoom Video Management API has a dedicated path for that job. The Zoom plugin for Claude's reference file, in Anthropic's knowledge-work-plugins repository, lists `/video_management/channels/{channelId}/playlists` for managing a channel's playlists, and adding them is a POST to that path. GET lists the channel's playlists, and DELETE deletes them.

```
GET    /video_management/channels/{channelId}/playlists    ListChannelPlaylists
POST   /video_management/channels/{channelId}/playlists    AddChannelPlaylists
DELETE /video_management/channels/{channelId}/playlists    DeleteChannelPlaylists
```

These three operations fall under the Playlists tag. PATCH on `/video_management/channels/{channelId}` is a different operation, `UpdateVideoChannel`, summarized as "Update channel".